Web fetch is a Claude Platform tool that fetches and reads content from specific URLs. Its purpose is to augment Claude's context with live web content, so Claude can work from what a given page contains. The basic version has the identifier `web_fetch_20250910`. Because web fetch is a server tool, one that Anthropic runs, the Claude API carries out the retrieval internally instead of leaving execution to the developer's code.